**Is it safe to say that prompts in Claude strict tool requests are never, ever retained? I'm writing it up for my team and want to be precise.**

"Never" overstates it. In requests that use strict tool use (tools with `strict: true`, whose inputs must follow your JSON Schema), prompts and responses are not retained beyond the API response, with exceptions. They can be retained when the model's own data retention requirements apply, or where retention is needed to comply with law or combat misuse.

Your write-up should also mention the tool schema, which follows a separate rule. The Claude API compiles each strict tool's `input_schema` into a grammar and caches the schema temporarily, for up to 24 hours since last use.